A `ValueError` from a non-streaming call with a large `max_tokens` is a guard built into the Claude API Python SDK. The SDK refuses a request that it estimates will run past about 10 minutes, since idle connections drop. Three changes suppress the guard: passing `stream=True`, switching to `messages.stream()`, or explicitly overriding `timeout`. Here is the first:

```python
for event in client.messages.create(
    model="claude-opus-5-6",
    max_tokens=64000,
    messages=[{"role": "user", "content": "Write a long story"}],
    stream=True,
):
    print(event.type)
```